Two AWS offerings serve Claude Opus 5.6, and they name it differently. An application on Claude Platform on AWS sends the same ID that the Claude API uses, as does one on either the Google managed or the Anthropic managed Claude Models on Google Cloud:

```text
claude-opus-5-6
```

An application that calls Amazon Bedrock's `bedrock-runtime` endpoint needs the longer form, in which the first segment permits worldwide routing by AWS:

```text
global.anthropic.claude-opus-5-6
```